An IT administrator, Gwen, keeps fielding tickets saying the internal agent acts differently from yesterday. She suspects edited settings and has been comparing files on each machine to work out which layer moved.

The agent is built on the Claude Agent SDK for TypeScript, and a hook callback on the `ConfigChange` event gives her a log. Its input, `ConfigChangeHookInput`, has a required `source` with five possible values: `"user_settings"`, `"project_settings"`, `"local_settings"`, `"policy_settings"` and `"skills"`. A `file_path` string may come with it, but that field is optional.

```typescript
function logChange(input: ConfigChangeHookInput) {
  console.log(input.source, input.file_path ?? "(no path)");
}
```

Gwen groups the log by `source`, since it is always there, and treats the path as extra detail. The input's `hook_event_name` is `"ConfigChange"`.